The duration reported for a resumed Claude Security scan is not pure running time, since it counts any period during which the scan sat stopped. Claude is required to state this in each delivery message it writes for a continued scan. The requirement appears in `continue-scan.md`, the recipe that the Claude Security plugin for Claude Code follows when a stopped scan is picked up again.